**Proving the domain and certificate of an MCP tunnel**

To be sure that a Claude Enterprise MCP tunnel has the correct domain and the correct certificate, send an actual tool call through one of its connectors in claude.ai. Nothing else establishes this. An engineer may be tempted to stop at the connection check once the tunnel client's log looks good, but the line found there confirms acceptance of the connect token and leaves the domain and certificate unproven. That line is `relay authenticated`.